`ModelContextProtocol` and `Anthropic.Mcp` divide the work in a C# project that manages its own Model Context Protocol (MCP) connection. The official `ModelContextProtocol` package supplies the MCP client itself. `Anthropic.Mcp` is a separate package containing the client-side MCP helpers, the functions that convert between MCP types and Claude API types. Add each one with the dotnet CLI:

```bash
dotnet add package Anthropic.Mcp
dotnet add package ModelContextProtocol
```